# Trust boundaries in the scan-plugins action

A workflow that scans external plugins handles text written by other people. The README for `scan-plugins`, a GitHub Action in `anthropics/claude-plugins-community`, describes several boundaries around that text and around the action itself.

The first concerns the reviewing model, which is `claude-opus-4-8` by default. The action gives it no tools. According to the README's isolation note, text inside a plugin "can at most change its own verdict". Three things limit even that influence: the policy prompt, a strict check of the answer's shape, and human review.

The second concerns the job. Because `scan-plugins` runs as a step inside the calling job, it shares that job's `GITHUB_TOKEN`. For repositories that accept fully untrusted submissions, the README advises moving the action into a separate job with `permissions: {}` for stronger isolation.

The third concerns which version of the action runs. Consumers are told to pin it to a commit SHA in every case and never to reference `@main`, with `validate-plugins/RELEASING.md` as the guide:

```yaml
      - uses: anthropics/claude-plugins-community/.github/actions/scan-plugins@<PINNED-SHA>
```

The fourth concerns credentials. Workload Identity Federation removes the need for a static Anthropic key. When `anthropic-federation-rule-id` holds a rule ID of the form `fdrl_...`, the action mints a GitHub OIDC token and exchanges it. That path has prerequisites: the calling job needs `permissions: id-token: write`, and both `anthropic-organization-id` (an org UUID) and `anthropic-service-account-id` (`svac_...`) must be supplied.